**Comparison: earlier models and Claude Fable 5 inside Cognition's Devin**

Cognition builds Devin, an autonomous AI software engineer. A claude.com article dated July 10, 2026 reported what Silas Alberti, the company's SVP of Research, and his team observed before and after Claude Fable 5.

| Area | Models before Claude Fable 5 | Claude Fable 5 |
|---|---|---|
| Time on task | Delegated agents held focus for a couple of minutes, maybe an hour, and then sessions drifted. Five ideas to weigh at once left a model confused. | Told at bedtime to keep going until Alberti woke, it worked eight hours straight and made real progress. |
| Migrations | A prior Opus model technically completed one database migration but introduced a series of subtle bugs. | On a migration that had tripped up earlier models, it stated the invariants it would hold itself to and executed against them. |
| Incident triage | Models tended to stay at the surface of the logs rather than dig for the relevant line. | It pinned down the root cause and said what it did not know. |

On triage, Alberti said earlier models would "confidently claim the first plausible thing they discover and then stop," and engineers learned to tune them out. In his view, Claude Fable 5's way of finding the root cause and admitting its gaps is what rebuilds trust.

Alberti ranked the first row as the largest difference. He calls it the horizon, or how long a model can be self-sufficient, and he said of the eight-hour run, "I hadn't seen that before." He placed the jump in a small class of true step changes that arrive roughly once a year.